On his first day with an unfamiliar project, a computer science student has an hour to work out which part talks to the model, which part draws the chat window and which part touches web pages.

The project is `browser-use-demo`, the Browser Automation Demo in Anthropic's claude-quickstarts repository, and its README names four key places. `browser.py`, in `browser_use_demo/tools/`, is the main tool and holds all browser actions. `loop.py` is the sampling loop, which makes the API calls and handles the responses. `streamlit.py` is the chat UI. The folder `browser_tool_utils/` holds JavaScript utilities for DOM extraction, element finding and form manipulation, where the DOM is the structure of elements that makes up a page. The last three sit directly under `browser_use_demo/`. For a question about API handling he opens `loop.py`, and for one about finding page elements he opens `browser_tool_utils/`.